"What happens if someone in the channel tells Claude to delete a user?" asks Grace, head of customer support at a music-lesson marketplace, whose team gets Amplitude numbers from Claude.

With the API key route of the Claude Tag Amplitude connector, the answer depends on the Agent Proxy, which injects the credential at the network boundary, outside the sandbox. Once an admin restricts the credential's methods to `GET`, the Agent Proxy attaches the key pair only to `GET` requests under `/api/`. A write or user-deletion call doesn't match the credential, never gets the key pair, and can't authenticate to Amplitude.

The protection holds only with that restriction in place. An Amplitude key pair has no read-only option, and a saved credential works with every HTTP method until the admin clears **All methods** and selects `GET` in the **Edit connection** dialog.